**How many candidate leaves do I compute per Access Transparency event: one, or one for each format?**

Let the event's optional fields decide. For Anthropic's transparency log (beta), look at which optional fields the served Activity Feed event has as strings. Rebuild the entry under each leaf version whose field set covers all of them, and under no other version.

An event with no optional field qualifies for every version, so you compute two candidates. The `0x01` and `0x02` entries share identical JSON but start with a different byte, which gives different hashes. An event with a string `user_profile_id` has one candidate only, `0x02`, because `0x01` lacks that field. The event verifies when its inclusion proof, the Merkle proof that a leaf is in the log, matches any one rebuilt leaf hash.